**Cancelling a run two seconds after kickoff gave me a `KeyError: ''` in my Claude Managed Agents event handler. What is sending an empty ID?**

The interrupt is. Whenever `user.interrupt` arrives while an outcome (a rubric-graded task in the Managed Agents beta) is active, you get a `span.outcome_evaluation_end` event with `result: "interrupted"`, even if the grader never started evaluating. With no start event to point to, `outcome_evaluation_start_id` is an empty string. Test it before using it as a key, as in this Python, where `event` is a dict and `starts` holds your saved start events by ID:

```python
start_id = event["outcome_evaluation_start_id"]
start = starts.get(start_id) if start_id else None
```

One case behaves differently: an interrupt sent while the session is paused at its session budget is accepted and ignored, and the outcome stays active.